Priya had two weeks to add four features to a Windows classroom app built on the Zoom Video SDK, and each one looked like a separate pile of documentation. She wanted one mental model that would carry across all of them.

The `video-sdk/windows` skill in the partner-built Zoom plugin (in the `anthropics/knowledge-work-plugins` repository) points developers in her position to `concepts/sdk-architecture-pattern.md`, which it labels the "MASTER DOCUMENT". That file teaches a universal 3-step pattern:

1. Get a singleton: the SDK, a helper, the session or the users.
2. Implement a delegate, meaning the event callbacks.
3. Subscribe and use.

According to the skill, a developer who learns these steps can implement any feature. For a specific feature, it says to start with this SDK Architecture Pattern, use the Singleton Hierarchy to navigate to the feature, and then find method signatures in the API Reference.